Holding the `org:admin` scope is not enough to manage admins in a Claude Console organization; how the access token was obtained matters too. Admin API requests that invite an admin, grant the admin role to a member, or change or remove an admin are limited to certain credentials. A token issued from a federation rule is not among them, even with `org:admin`.